**Late results that can invalidate the prompt cache**

A late result, in the async tools feature of the Claude Messages API, is a tool result sent later in the conversation for an earlier call. The response that precedes it determines the risk to the prompt cache:

- After an empty response, or a response that you leave out of `messages`, a late result can invalidate the cache from the previous result on.
- Right after a response that ends at a `compaction` block, a late result can invalidate the cache from the call's latest result before the block on.